An exposed machine is the more serious of the two incident types for Claude Code's self-hosted Agent Proxy. It covers any case where more than the Agent Proxy key may have been exposed, such as the proxy's other files, its Kubernetes Secrets, or its cloud identity. In that situation, treat everything the proxy had or saw as exposed. The response replaces the proxy in three stages: cut off the old proxy, rotate credentials, and set up a new proxy.